Months after an administrator locked down a scheduling add-on, a veterinary clinic network's developer removes it from four Slack setups by mistake. Adding it again is refused.

The Claude Tag API (beta, Claude Enterprise organizations only) can return a removed plugin to a Bundle, the instructions and access attached to Slack channels or workspaces, only when two things hold. The organization has no restriction on changes, and the plugin still meets the conditions for adding plugins. An administrator's `not_available` setting or a group's own installation setting breaks the second.

Clearing those settings can expose the plugin to more members, so order matters:

1. Record the current `not_available` and group settings.
2. Clear them.
3. For each of the four Bundles, read the list, include the plugin in `plugin_ids`, and call Update Bundle Plugins.
4. Reinstate the recorded settings only after all four hold the plugin.